**Teaching Claude a user's people, projects and terms**

To have Claude act "like a colleague, not a chatbot," as the plugin's README puts it, Anthropic combined three features: a way to manage tasks, a memory of the workplace, and a dashboard that shows things visually. Together they let Claude learn the user's people, projects and terminology. This bundle is the productivity plugin, hosted in the knowledge-work-plugins repository on GitHub. Claude Code can run it too, but it was designed primarily for Cowork, the agentic desktop application from Anthropic.